A cloud engineer whose workloads run in Europe searches his local AWS region's audit history for Claude's failed sign-in and finds nothing. Claude had reported HTTP 502 `injection failed` on an AWS role connected through Claude Tag's federated agent access.

He should look in CloudTrail for the role's `AssumeRoleWithWebIdentity` event, in the US East (N. Virginia) region or a multi-region trail, and allow for log delivery delay.

If the event failed, or the error's reason says that the sign-in was refused, he treats it as AWS refusing `AssumeRoleWithWebIdentity`, even when he finds no event. Otherwise, if the event succeeded or there is no new event, he investigates a request failing after a successful sign-in. Unless the reason says the sign-in was refused, no new event can mean Claude reused credentials from an earlier sign-in.